**Q: I assumed the preserved-thinking check is a byte-for-byte comparison of my JSON. Will any formatting change cost me the reasoning?**

Several formatting differences are ignored. On Claude Fable 5.1/5.2, Mythos 5.1/5.2, Opus 5.5+, Sonnet 5.5+ and Haiku 5.5, the Claude API verifies that replayed thinking blocks match the conversation before them. That check, and the `prefix_diff.py` script that mirrors it, disregards `cache_control` markers, key order, whitespace-only text blocks, whitespace at the start or end of a text block, and whether content is a string or a single text block. Whitespace inside the text is different: collapsing two spaces to one mid-sentence, or reflowing the lines of an earlier message, counts as a change.